**Q: 4K monitor, tiny toolbar icons. With the Claude computer use tool, clicks reach the toolbar but miss the icon. What helps?**

Near misses usually have one of three causes: the target is very small, downscaling a 4K or larger capture threw away detail, or the resize distorted the aspect ratio. Your setup could easily hit the first two.

Try these fixes:

- Leave the `zoom` member of `computer_toolset_20260801` enabled and implement it in your environment. It lets Claude inspect a region at full resolution.
- Capture at a lower DPI, or crop the screenshot to the region that matters.
- Scale width and height by the same factor when you resize, so the proportions stay intact.